**Briefing for a biostatistician reviewing a clinical-trial-protocol draft**

Drafts from the clinical-trial-protocol skill, published in Anthropic's anthropics/healthcare repository, are preliminary and do not substitute for professional biostatistician review. Three parts of the step file `04-protocol-operations.md` bear on that review.

**Sensitivity analyses in Section 9.4.10.** Expect five. Two mark the extremes: the conservative worst-case (intervention = worst, control = best) and the optimistic best-case (intervention = best, control = worst). The complete case analysis keeps only observed outcomes under the MCAR (missing completely at random) assumption. The tipping point analysis looks for the assumptions that would change conclusions. The pattern-mixture analysis models outcomes by missingness pattern and is meant for missingness that is potentially informative.

**Grounds for stopping early.** Futility is the ground tied to an interim analysis, which would show a low probability of achieving the study objectives. A second ground is an unacceptable safety profile, where serious adverse event (SAE) rate or severity exceeds acceptable risk. The remaining four are external data that make the study obsolete or unethical, a decision by FDA or another regulatory authority, a sponsor decision on business, financial or strategic grounds, and failure to enroll enough participants within a reasonable timeframe.

**Where analysis falls in a planned closure.** The skill lists statistical analysis fifth of eight items. Before it come the last participant's last visit, collection and entry of all data, resolution of all queries, and database lock. After it come the final study report, close-out visits at all sites, and archiving of study records.